A lunch meeting is an hour away, and Devon, who sells commercial kitchen equipment, cannot recall what he last discussed with the restaurant owner he is about to see. He has kept a journal in solstone, a personal journal platform, so the history exists somewhere on his computer.

The solstone connector for Claude is built for moments like this one. With it, Claude can work from Devon's journal in three ways that solstone's listing names: it can look someone up before Devon meets them, catch up on a project, or find what was said in a conversation. Devon can ask Claude who the owner is according to his journal, then ask what was said in their last conversation. The answers draw on his own solstone journal, and only on the parts of it he has chosen to let Claude see.